**Memo to a product manager: what async tools change for our users**

You asked why the assistant goes quiet when someone starts a build, and whether the async tools feature of the Claude Messages API would help. It would for some of our tools, and it would be the wrong choice for others.

The silence comes from how ordinary tool results are delivered. If Claude calls several tools in one turn, it sees nothing from any of them until the slowest has returned. A build that takes minutes therefore holds back the quick file lookup that was requested beside it.

Async tools change the order of events. Our application acknowledges the slow call straight away by marking it as running, and it sends the real result when the work is finished. Claude carries on in between. For the person at the keyboard, this means that Claude can say what's going on and can reply if they send another message before the build ends.

Here is how I would sort our tools:

- **Build, test suite and the job that we run on the staging system:** make these async. Each takes minutes, which is the case that the feature is designed for.
- **File lookup and ticket search:** leave these as ordinary results. They finish in seconds, and sending a result later usually costs an extra request and response, so we would add complexity for little benefit.

The engineering work is on our side, since our application runs the jobs, does the waiting and sends each result.